Inference hooks cover the inputs and tool steps of a tool-using flow, but not its last leg. Consider a Cowork request in a Claude Enterprise organization in which Claude calls an O365 MCP connector. The prompt is hooked, the tool call is hooked when **Validate tool calls** is on, and the tool result is hooked. At each of these points the flow waits until the organization's AI security server returns its allow or deny verdict. The final response that Claude sends back to the application is not hooked today.